**Rewriting Agent Sandbox objects with an empty patch**

Sandboxes, claims, templates, and warm pools in all namespaces get stored as `v1beta1` through a merge patch of `{}`. The work is finished when all output lines end in `patched (no change)`; a refused patch means fixing its cause and rerunning.

```bash
for type in sandboxes.agents.x-k8s.io sandboxclaims.extensions.agents.x-k8s.io \
  sandboxtemplates.extensions.agents.x-k8s.io \
  sandboxwarmpools.extensions.agents.x-k8s.io; do
  kubectl get "$type" -A \
    -o jsonpath='{range .items[*]}{.metadata.namespace} {.metadata.name}{"\n"}{end}' |
    while read -r namespace name; do
      kubectl -n "$namespace" patch "$type" "$name" --type=merge -p '{}'
    done
done
```

This cluster-wide loop is step 4 of moving self-hosted Claude Managed Agents sandboxes on GKE from `v1alpha1` to `v1beta1`.